Bug reports at a 3D-printing service say that the agent's print-setup advice changed last week. The developer's release log records exactly which revision of the uploaded slicing guidelines went out that day, and he wants to look up that revision alone.

The guidelines are a custom skill, and the Claude Platform Skills API retrieves one version of a skill with the Get Version operation:

```http
GET /v1/skills/{id}/versions/{version}
```

Two values go in the path. `{id}` is the skill's ID, for example `skill_abc123`, and `{version}` is the version from his log. Two neighboring calls answer different questions: Get Skill, `GET /v1/skills/{id}`, retrieves the skill, and List Versions, `GET /v1/skills/{id}/versions`, lists its versions. Since he already knows both the skill and the version, Get Version is the direct request.